**Claude Code insists a web page says nothing about rate limits. I'm staring at the rate limits paragraph right now. How do I get it to look properly?**

Ask Claude to fetch the page again, and this time say what it should look for, for example: "Fetch that URL again and find the paragraph on rate limits." With the WebFetch tool in Claude Code, Claude usually receives an answer to the question it asked about the page, so a reply can miss material that the question didn't touch.

If you want Claude to work from the raw page, have it run `curl` on the URL through the Bash tool.